**The life of a refused request on the Claude API, seen from C#**

A refusal is a response in which Claude declines the request, marked by `StopReason` equal to `"refusal"`. Such a response carries a structured object, `StopDetails`, with two fields worth logging: `Category` and `Explanation`. Anthropic's C# SDK exposes them like this:

```csharp
if (response.StopReason == "refusal" && response.StopDetails is { } details)
{
    Console.WriteLine($"Category: {details.Category?.Raw()}");
    Console.WriteLine($"Explanation: {details.Explanation}");
}
```

What happens next depends on whether the request opted in to fallbacks. A fallback is a second model that serves a request the first model declined. Nothing of the kind happens automatically: a refused request without fallbacks simply stops, and no other model takes it over.

The server-side opt-in is a beta feature, set on the beta messages call, whose `MessageCreateParams` comes from `Anthropic.Models.Beta.Messages`:

```csharp
var response = await client.Beta.Messages.Create(new MessageCreateParams {
    Model = "claude-fable-5-2",
    MaxTokens = 4096,
    Fallbacks = new Default(),
    Betas = ["server-side-fallback-2026-07-01"],
    Messages = messages,
});
```

`new Default()` is the C# spelling of the API's `"default"` form. Code for `claude-fable-5-2`, `claude-fable-5-1`, `claude-opus-5-6`, `claude-opus-5-5`, `claude-opus-5`, `claude-sonnet-5-6` and `claude-sonnet-5-5` should include it by default.

The refusal category decides the outcome. If the category has a recommended fallback, that model re-serves the request inside the same call, so the application sends no second request. If the category has none, the refusal stands, and the application still has to handle it. Server-side fallbacks are documented only for the Claude API and Claude Models on Google Cloud (Anthropic managed).